# FAQ: defining tools for Claude in OpenAI's format

These answers cover function calling through Anthropic's OpenAI SDK compatibility layer, which accepts Chat Completions requests for Claude models and is meant primarily for evaluation.

**Must I rewrite `functions` as `tools` first?**
Either style works. `tools[n].function` and the older `functions[n]` both have full support for `name`, `description` and `parameters`. In conversation history, `assistant` messages may carry `tool_calls` or `function_call`. OpenAI has deprecated `functions` and recommends `tools`, so new code should follow that advice.

**I marked my function `strict`. Why might the arguments still deviate from the schema?**
The layer ignores `strict` on a tool or function definition, in both styles, so the tool use JSON is not guaranteed to follow the supplied schema. For strict schema validation, use structured outputs with the native Claude API.

**Is `strict` ignored everywhere, then?**
No. In `response_format` it is mandatory: only `json_schema` with `strict: true` is accepted. The same word is required in that field and disregarded in tool definitions.

**Can I make the model call a tool?**
That depends on the model. On some Claude models, a `tool_choice` that forces a call, meaning `"required"` or a named function, returns a 400 error. Set `tool_choice` to `"auto"` on those models.

**What about several calls in one turn?**
The `parallel_tool_calls` field is fully supported, so it can stay in the request as written.